A smart-home setup assistant on the Claude API had a router admin password in its `system` field by mistake. The developer removed it, set `prefix_mismatch_behavior` to `"drop_block"` so requests would keep succeeding, and assumed the cleanup was finished.

It wasn't. `"drop_block"` leaves the old thinking in the stored history, and any of those blocks can repeat the password. A developer can't read or edit what is inside them, so there is no way to clear one as safe.

After removing a secret, personal data or injected text, the `thinking` and `redacted_thinking` blocks themselves must be deleted. When the text first appeared in a message, the deletion covers each such block after that first appearance. When it was in `system` or `tools`, as with this password, all of them go. The stripped blocks then stay out of every later request.